Drill-down rows in the Common Room plugin's manager-report skill each describe one rep action. A row gives the date, rep, action type, play, destination, `status`, contact email, domain and `recordId`. Failed sends are included, so Claude shows the status. Contact names and titles are not in the row; they come from `list_objects` with the contact's `id` and these properties:

```
properties: ["fullName","title"]
```

That lookup takes one call per contact, so Claude runs it only for the rows it shows.